**Notebook entry: counting patches to see which Claude image limit binds (Python)**

Question for today: on a standard-resolution-tier Claude model, which of the two image limits actually decides the size? The edge limit allows at most 1,568 px on a side (2,576 px on the high-resolution tier). The visual token limit allows 1,568 tokens (4,784 on the high-resolution tier), where one token covers a 28×28 pixel patch.

```python
import math

def count_image_tokens(width: int, height: int) -> int:
    return math.ceil(width / 28) * math.ceil(height / 28)
```

| Size | Patches | Tokens | Fits the standard tier? |
|---|---|---|---|
| 1920×1080 screenshot | 69 × 39 | 2,691 | No |
| 1568×882 | 56 × 32 | 1,792 | No |
| 1456×819 | 52 × 30 | 1,560 | Yes |
| 1075×1520 A4 scan, 130 DPI | 39 × 55 | 2,145 | No |
| 924×1307 | 33 × 47 | 1,551 | Yes |

*Screenshot.* My first guess was to scale the long side to 1,568, giving 1568×882. That size is over the token budget. Claude keeps the aspect ratio and takes the largest size satisfying both limits, which is 1456×819. Rescaling from my guess would put every coordinate noticeably off target.

*Scan.* Neither side reaches 1,568 px, yet the page is shrunk to 924×1307 purely on token cost. Missing this case is the most common cause of misaligned coordinates.

*Takeaway for the pipeline.* The token limit governs nearly all photos and screenshots. The edge limit takes over only for elongated shapes such as panoramas or tall phone screenshots. The counter above checks just one of the limits, so the final size should come from Anthropic's reference resize implementation and not from hand scaling.